While reconciling last year's spreadsheets, a finance analyst at a publishing house finds an identifier for a project label category that she suspects has since been retired. She asks a developer whether it can still be looked up, or whether retiring it put it out of reach.

It can be looked up. In the Claude API's beta organization reference, such a category is a tag key, and the Get Project Tag Key endpoint retrieves one tag key whether it is archived or not. The developer puts the identifier from the spreadsheet into the path as `project_tag_key_id`:

```
GET /v1/organizations/apps/project_tag_keys/{project_tag_key_id}
```

Archiving does not stop this call from returning the key, so the same request serves for a key still in use and for one that has been archived.